Theater technicians script their lighting cues in a niche language made for one console, and a developer has built them an assistant on Claude Fable 5.1. It also has a tool that returns stage plot images as base64-encoded text. Routine cue edits are occasionally blocked with `stop_reason: "refusal"`.

This setup combines two known triggers for false positives from Claude Fable 5.1's safety classifiers, and each has its own remedy. For a lesser-known programming language, give the model context about what the language is and how it works, for example access to the console language's documentation. For a tool that puts base64-encoded data into the model's context, the recommended fix is to remove the tool, so the stage plot tool comes out of the assistant's tool list.